`user_channel` is the resource name in the granular OAuth scopes for three account-level channel endpoints in Zoom Team Chat. Getting a channel lists `team_chat:read:user_channel`, updating one lists `team_chat:update:user_channel`, and deleting one lists `team_chat:delete:user_channel`. Each has an `:admin` form as well. Batch delete channels uses another resource name, with `team_chat:delete:channels` or `team_chat:delete:channels:admin`. These pairings appear in `granular-scopes.md`, the OAuth scope reference of the Zoom plugin in Anthropic's `knowledge-work-plugins` repository.